One customer reports that a tool is missing from Lena's MCP server, although it shows up whenever she tests. She suspects the customer's client announces fewer optional features than hers does.

She can test the theory with **Advertised Extensions** in the MCP Inspector web client's Server Settings. It controls which extensions the Inspector declares in `capabilities.extensions` when it connects. The setting is a debugging knob, because a server may legitimately change what it registers based on what the client advertises. Lena unchecks an extension, reconnects, and compares the list on the Tools tab.

To see the effect in a known case first, she can uncheck the Tasks extension and reconnect against the Inspector's `test-servers/configs/advertised-extensions-http.json` fixture, where a tool disappears from the list.